While preparing the `package.json` of a new ecosystem test project for the Anthropic SDK for TypeScript, Noor reaches the obvious question: which version of the SDK itself should she list as a dependency?

The answer is none. A project must not list `@anthropic-ai/sdk` in `package.json`. The runner first does a frozen install from the project's lockfile and then adds `../.pack/anthropic-ai-sdk.tgz`, the packed SDK tarball, on top. Keeping the SDK out of the dependency list means the lockfile never pins a previous build of the SDK.

For everything else the project depends on, Noor pins each dependency to an exact version and commits the lockfile, which is what the frozen install reads.